**Q: I was about to announce zero data retention for our customers. We use Claude via a cloud platform rather than directly. I figured that changes nothing, right?**

Hold the announcement until you've talked to your account team. When you use Claude through a cloud platform and plan to offer zero data retention (ZDR) to your end customers, the customers who use Claude through your product, the first move is to ask your account team whether you can. For the related setup of user profiles, which let Anthropic tell each end customer's traffic apart, cloud platform users have a separate starting point: Anthropic's guidance on using user profiles on a cloud platform.